`client.beta.sessions.events.stream(session.id)` opens the event stream of a Claude Managed Agents session in the TypeScript SDK's beta namespace. In the basic loop for custom tools, the client awaits this call before it sends the `user.message`. It then reads events with `for await` and switches on `event.type`.

```typescript
const stream = await client.beta.sessions.events.stream(session.id);
await client.beta.sessions.events.send(session.id, {
  events: [{ type: "user.message", content: [{ type: "text", text: "..." }] }],
});
for await (const event of stream) {
  switch (event.type) {
    case "agent.custom_tool_use":
      // handle by event.evaluated_permission
      break;
  }
}
```